Ben, an office manager and Owner on a Claude Team plan, ran a workshop introducing staff to Claude Cowork. A show of hands at the next meeting gave him only a rough idea of how many people tried it, and he wants actual numbers.

Analytics > Cowork provides usage and activity metrics for Claude Cowork across the organization. It belongs to usage analytics, which is available to Team plan Owners and Primary Owners and to Enterprise plan Owners, Primary Owners and Admins. Ben clicks his initials in the lower left corner, selects Analytics, and opens the Cowork option. The page shows Cowork sessions per day, the percentage of users with one or more Cowork sessions, and daily, weekly and monthly active Cowork users. The percentage tells him how widely staff tried it, and sessions per day shows the volume of use.